Reselling API access, or operating a model gateway, is a promptable offering on Claude Platform: end customers send their own prompts, and Claude's responses are passed through to them. An agent or app builder falls in the same class. Its end customers write instructions for agents of their own and get back whatever those agents produce. Promptable is one of two classifications, the other being non-promptable, and both are decided by what end customers can do.